A Workload Identity Federation rule with the `org:admin` scope lets a Claude Console organization's data-collection service call the Usage and Cost Analytics API (beta) using short-lived tokens, leaving no long-lived key that could leak. The other option is an Admin API key. In that case the service should get a key of its own, stored in a secrets manager and rotated regularly. For a Console Admin API key, a key expiration chosen at creation enforces the rotation.